Claude Sonnet 5.6 matches Claude Sonnet 5.5 on price ($2 input and $10 output per million tokens), context window (1M tokens), and max output (128K tokens). The two differ in three areas.

| | Claude Sonnet 5.6 | Claude Sonnet 5.5 |
| :---- | :---- | :---- |
| Thinking | Adaptive, always on | Adaptive, and up-front thinking can be turned off |
| Default effort (Claude API) | `medium` | `high` |
| Reliable knowledge cutoff | October 2026 | June 2026 |